Bug reports reach Amara, the on-call engineer for a shipping API, all day long. For each one she works out which of her open sessions has the relevant code in view, and she often picks wrong.

In Claude Code Projects, Claude does that sorting. The feature is in public beta on Pro, Max, Ultra, Team, and Enterprise plans. A project gives her one conversation to send work to, and threads are the separate sessions that carry the work out.

Whenever a bug report, a stack trace, or a list of tasks comes up, Amara pastes it into the project conversation. Claude starts a thread for each piece of work, or passes it to the thread already working in that area. Not every message becomes a thread: Claude answers quick questions in place, right in the conversation.